**Decision guide: which `client.init()` options to set in Zoom Component View**

Component View is the embeddable option of the Zoom Meeting SDK for Web, and `await client.init()` configures it. The zoom-meeting-sdk-web skill in the partner-built Zoom plugin (Anthropic's knowledge-work-plugins repository) marks a single option as required: `zoomAppRoot`, the HTMLElement that contains the meeting. The remaining options depend on what the app needs.

- **If the display language matters,** set `language` to a string such as 'en-US'.
- **If you want debug logging,** turn on `debug`, which is false by default.
- **If media fixes should be applied automatically,** enable `patchJsMedia`. It starts as false.
- **If the SDK should clean up when the page unloads,** enable `leaveOnPageUnload`, also false unless set.
- **If you want higher resolution,** use `enableHD` for 720p or `enableFullHD` for 1080p. The skill calls SharedArrayBuffer, a browser feature enabled through HTTP headers, critical for HD. It enables 720p/1080p video as well as gallery view, virtual backgrounds and background noise suppression.
- **If the video area needs sizing,** use `customize.video`, which has `isResizable` and `viewSizes: { default: { width, height } }`.
- **If you want to choose the meeting details,** fill `customize.meetingInfo` from 'topic', 'host', 'mn', 'pwd', 'telPwd', 'invite', 'participant', 'dc' and 'enctype'.
- **If the toolbar needs your own action,** add an object with `text`, `className` and `onClick` to `customize.toolbar.buttons`.
- **If the app targets Zoom for Government (ZFG),** look at `webEndpoint` and `assetPath`, the two string options that the skill groups under ZFG. The `assetPath` option gives a custom path for the AV libraries when they are self-hosted.